**Designing a database table for grader verdicts from Claude Managed Agents. What columns will I need?**

Base the table on `span.outcome_evaluation_end`, the event that Managed Agents (beta) emits when the grader finishes scoring one iteration of an outcome against its rubric:

```json
{
  "type": "span.outcome_evaluation_end",
  "id": "sevt_01jkl...",
  "outcome_evaluation_start_id": "sevt_01def...",
  "outcome_id": "outc_01a...",
  "result": "satisfied",
  "explanation": "All 12 criteria met: ...",
  "iteration": 0,
  "usage": {"input_tokens": 2400, "output_tokens": 350, "cache_creation_input_tokens": 0, "cache_read_input_tokens": 1800},
  "processed_at": "2026-03-25T14:03:00Z"
}
```

`id` identifies this event, and `outcome_id` ties it to the outcome. `result` is one of `satisfied`, `needs_revision`, `max_iterations_reached`, `failed` or `interrupted`. `iteration` counts from 0, `explanation` is text, and `usage` nests four token counts that you can flatten into columns. Allow an empty string in `outcome_evaluation_start_id`, which happens when an interrupt lands before evaluation starts.